The start command for Lena's dashboard works only from inside the `web` directory, but she opened the repository's top folder so Claude can see everything. Previews in the Code tab of the Claude Desktop app are configured in `.claude/launch.json`, and each configuration entry accepts a `cwd` string that sets the working directory for that server. The path is relative to the project root, and when `cwd` is omitted it defaults to the project root, which is why her command failed. She adds it to the entry:

```json
{
  "name": "dashboard",
  "runtimeExecutable": "npm",
  "runtimeArgs": ["run", "dev"],
  "cwd": "web",
  "port": 3000
}
```

When she wants to refer to the project root explicitly, she can write `${workspaceFolder}` in `cwd`.